Seven steps take a small business owner's hand-done routine to a shared, reusable skill. Claude first watches the task or hears it described, then separates the varying parts from the fixed ones, and third locates the approval gates where the owner has to agree. Writing the skill comes fourth and testing it on a real case fifth. Registration and cadence follow as step six, and sharing with approval closes the sequence. This is the procedure laid out by `build-agent`, a skill in Anthropic's Small Business plugin.